**Plugins** in Claude Desktop is where each user connects to the BigQuery MCP server that an admin has set up for a deployment on third-party inference. Under **From your organization**, the user clicks **Add** next to **BigQuery** and then approves Google's consent screen in the browser. Claude Desktop asks Google for offline access on its own, which lets the token refresh in the background with no further sign-in.